A network engineer sees Claude Desktop on 3P (third-party) contacting `downloads.claude.ai` for a catalog file, which the firewall drops, and he wants that request to stop at the app.

The request comes from `modelCatalogEnabled` ("Model catalog metadata"), a boolean available since version 2.110.0 and on unless set to `false`. While it is on, the app fetches Anthropic's signed model catalog, which supplies model picker names, descriptions and effort options. It comes from `downloads.claude.ai`, or from `modelCatalogUrl` if that key is set.

```json
{"modelCatalogEnabled": false}
```

With the key off, the app makes no catalog request and uses only its bundled copy. A newer model may then show no effort options until the app is updated. The key is not available in the Admin Console, so he sets it in an MDM profile or the local configuration file, or returns it from a bootstrap server.